Denying `bedrock-mantle:CallWithBearerToken` and `bedrock:CallWithBearerToken` for tokens of type `LONG_TERM` has one effect: IAM users covered by the policy can't call Amazon Bedrock, including Claude, with a long-term bearer token (Amazon Bedrock API key). The policy doesn't stop anyone from generating such a token. Generation is controlled by different policies, which the Amazon Bedrock User Guide describes under "Control permissions for generating and using Amazon Bedrock API keys", alongside a sample of the Deny policy.